After a long pause, a courier company revives a small tool that reads its Claude Enterprise settings. The stored key is unchanged, yet requests are refused. The developer tries to make a fresh key with the same permission and can't find it among the options.

The permission was `read:compliance_org_settings`. Before June 30, 2026, the Compliance API's effective organization settings endpoint (`GET /v1/compliance/organizations/{org_uuid}/settings`) required that separate scope. It was retired: it can no longer be selected or granted when a key is created, and a key carrying only that scope receives 403 Forbidden.

The repair is a new Compliance Access Key with `read:compliance_org_data`, sent in the `x-api-key` header in place of the old one. Once the tool works again, the old key still appears in the response's `api_keys` list for audit and cleanup, although its scope grants no access.